**Sign-in blocked after deleting a Claude identity provider**

After a parent organization deletes an identity provider (an SSO application), users on one of its domains may find they can't sign in. The fix is to route that domain to a different identity provider. The block arises when the domain has no other identity provider with SSO set up, because deletion leaves the domain's Require SSO settings in place unless the deleted provider was the last with SSO connected. This behavior belongs to Claude's multiple identity providers beta, for centralized management on Enterprise plans and Claude Platform.